Anthropic Ruby SDK version 0.1.0-alpha.1 (anthropic-sdk-ruby, 2025-04-08) extended its coverage of models and tool features. The release added claude-3.7 together with support for thinking, and it added a new Haiku model. It also brought in the `computer-use-2024-10-22` beta and support for disabling tool calls. Computer use arrived in this alpha under that beta identifier.